Fatima, a data engineer, asked Claude Code to rename a column across her pipeline. Claude edited three files directly and changed several more by running a shell command. When she reviews that one request's edits, only the three files appear.

Once Claude has edited files, both the diff panel and the diff dialog that `/diff` opens in Claude Code offer turn views, labeled `T1`, `T2`, and so on, each showing one turn's edits. These views are built from Claude's file edits and not from git. A change Claude makes through a shell command is therefore absent from them and appears only under `Current`, the working-tree view.

To see the rest of the rename, Fatima opens the `source` picker, selects `Current` with `Up` and `Down`, and presses `Enter`. The files changed by the shell command are listed there.